Every time Wen returned to her payments refactor, she opened a list of past Claude Code conversations and scrolled until she found the right one. She already knew exactly which conversation she wanted and wished she could name it on the command line.

`claude --resume` in the Claude Code CLI takes an argument that identifies a session, meaning a saved conversation tied to a project directory. It accepts three forms:

```bash
claude --resume <name>
claude --resume <session-id>
claude --resume <transcript-path>
```

The first resumes the named session directly. The second resumes the session with that ID. The third resumes the session stored in a `.jsonl` transcript file, and the path has to be absolute. With no argument at all, `claude --resume` opens the session picker, which is the list Wen had been scrolling through.